Removing the homepage or the logo from an OAuth app, with nothing else altered, can be done even when the homepage's domain hasn't been proven. Sending any other change for review, such as a new app name, depends on the homepage being on a domain proven in the Claude Console. This is one of the domain rules for Sign in with Claude, which is in beta.